Initiating and completing a multipart file upload for a Zoom clip is done with `POST /clips/files/multipart/upload_events`, while the multipart files themselves are uploaded with `POST /clips/files/multipart` (`UploadIqMultipartClipFile`). Uploading a clip file uses `POST /clips/files` (`UploadClipFile`).

```
POST /clips/files/multipart/upload_events
POST /clips/files/multipart   # UploadIqMultipartClipFile
POST /clips/files             # UploadClipFile
```

These three calls form the Upload tag of the Zoom Clips API in `clips.md`, part of the partner-built Zoom plugin for Claude.